"This report will be read by institutional investors making million-dollar decisions" is the premise behind a five-part standard: complete, comprehensive, professional, thorough and dense. The stated benchmark is research that cannot be told apart from that of JPMorgan or Goldman Sachs, closing out what the instructions describe as a 6-10 hour equity research process. Anthropic's initiating-coverage skill sets this target in Task 5, Report Assembly.